The technology manager of a regional insurance broker has two projects on her list. One concerns how the office handles telephone calls through Zoom. The other concerns the customer support desk, where an automated agent may handle some inquiries. The `choose-zoom-approach` skill in the partner-built Zoom plugin, found in Anthropic's knowledge-work-plugins repository, has a decision framework that pairs each problem type with a primary Zoom surface, meaning the integration product to build on.

Phone workflows go to the Phone surface (`phone`), which settles her first project. Contact Center or Virtual Agent flows go to either the Contact Center surface (`contact-center`) or the Virtual Agent surface (`virtual-agent`), which covers the second. The framework keeps these as two separate rows, so Claude is directed to one surface for the telephone work and to one of two others for the support desk.